# How Claude Desktop reads a host's SSH configuration

Claude Desktop opens an SSH remote session through one of two clients: the device's own OpenSSH client or the SSH client built into the app. On macOS and Linux the OpenSSH client is the default, and on Windows the default depends on the host. Both clients use the host's entry in the user's `~/.ssh/config`, but they use different amounts of it.

**The OpenSSH client.** The `ssh` program reads the entry itself, so settings such as `ProxyJump`, certificate host keys and GSSAPI authentication take effect. One limit remains: Claude Desktop connects only to the resolved hostname that passed its `sshHostAllowlist` setting.

**The built-in client.** These parts of the entry apply:

- the hostname
- the port
- the user
- the identity file
- the SSH agent
- `ProxyCommand`

**Keys with a passphrase.** An identity file is the key that the user signs in with. When it has a passphrase and the OpenSSH client makes the connection, Claude Desktop asks for the passphrase once the host's key is verified. The exception is the Microsoft Store app with `sshTransport` set to `system-openssh`, which can't ask for a passphrase. The built-in client skips a passphrase-protected identity file, so the user loads that key into the SSH agent or uses an unencrypted key.

**Hosts behind a bastion.** A bastion is an intermediate machine that users pass through to reach the target host. Describe that route in the host's entry with `ProxyJump` or `ProxyCommand`. `ProxyJump` works only with the OpenSSH client, so a device that connects with the built-in client needs `ProxyCommand`.